Tomás, a backend developer, is tired of web results that arrive as long, messy stretches of text. His program needs data in a structured form that code can read, and he would also prefer to avoid choosing by hand where each question should be looked up. Nimble, a web search and extraction connector in the Claude marketplace, addresses both points in its listing: "Each query is routed to the right sources and returned as structured JSON instead of noisy text." Two things happen to a query, by this account. Nimble first directs it to the sources that suit it, and then hands back the results as JSON, a structured data format. This description is the listing's own claim about the product.